**We deleted our EFS bucket by accident. Recreate it with the same name?**

*A workspace had been using it. My instinct is that an identical name means Anthropic's configuration would just pick it up again.*

Don't reuse the name. If you delete a customer-owned Amazon S3 bucket that a workspace has used with Enterprise Frontier Safeguards (EFS, in beta), you shouldn't create it again under the same name while its storage destination is listed. You can check that list under **Storage destinations** on the Data retention page in the Claude Console, with **Organization** selected at the top. Set up a new bucket with a new name instead. If Anthropic has been unable to write for more than about an hour, tell your Anthropic account team at once.